An alert in a Ruby app for veterinary-clinic scheduling fires whenever a clinic's approval field comes back empty. It went off for two clinics this week, and the developer wants to know whether either alert matters.

The field is `programs.efs` on the clinic's user profile, which carries its Enterprise Frontier Safeguards (EFS) status on Claude Platform. The empty value is `null`, which appears as `nil` in Ruby, `None` in Python and Rust, and `Optional.empty()` in Java. Its meaning depends on what the platform did beforehand.

The company removed the first clinic's EFS eligibility mark last week, and an empty value is expected after that removal. The second clinic's mark was never removed, so its empty value calls for the "A customer has no status" troubleshooting procedure. The alert becomes useful once it skips clinics whose mark the company removed itself.